"Find the cloud cost anomaly" is a Claude Academy use case in the Engineering category. It runs in Claude Cowork and is listed at 10 minutes. The workflow has Claude compare a month of cloud costs against a baseline and write a cost-anomaly report. That report answers three questions: where the bill jumped, why it jumped, and who owns the fix.